An engineering manager notices that one teammate's Claude Code events never show up on the usage dashboard, although the collector address is fixed in managed settings. The teammate has `OTEL_LOGS_EXPORTER=none` in her shell.

Locking the OpenTelemetry destination, which Claude Code does on v2.1.217 or later, doesn't lock the exporter selectors, the variables that choose how each signal is exported. Claude Code keeps developer-set values of `OTEL_METRICS_EXPORTER`, `OTEL_LOGS_EXPORTER`, and the beta `OTEL_TRACES_EXPORTER`. A developer can therefore still turn a signal off or switch it to the console exporter. To lock the selectors, an administrator sets them in managed settings too:

```json
{
  "env": {
    "OTEL_METRICS_EXPORTER": "otlp",
    "OTEL_LOGS_EXPORTER": "otlp"
  }
}
```

Organizations with more than one admin source should check how the `env` block merges. Sessions that use the Enterprise Admin Console's collector are a separate case.